**`BetaMCPToolset`**

`BetaMCPToolset` is an object type in the Claude beta Messages API and a member of `BetaToolUnion`, the union of tool definitions. It holds the configuration for a group of tools from an MCP server. Through it, a developer sets the enabled status and `defer_loading` for all tools from that server, and can optionally override those settings for individual tools.